Two different failures show up in the error log of a bird-identification app on the day its live replies ship: some stream requests return 400 and others return 404. The retry loop treats them identically, which hides two separate mistakes.

The app uses event deltas, the beta text previews of Claude Managed Agents, and each status code points somewhere specific.

- **400 naming `event_deltas`:** a value was rejected. The `event_deltas[]` query parameter accepts only `agent.message` and `agent.thinking`.
- **404 on the stream URL:** the path is wrong, an ID is wrong, or the request carries no managed-agents beta header at all.

For the 404, check that `managed-agents-2026-04-01` is sent, then compare the path. The session stream is `/v1/sessions/{session_id}/events/stream` and a thread stream is `/v1/sessions/{session_id}/threads/{thread_id}/stream`. No `/threads/{thread_id}/events/stream` endpoint exists.